**Q: Think I found a security hole in Claude Duet. Where do I report it?**

Report it through Anthropic's bug bounty program on HackerOne. Claude Duet, Anthropic's agent that acts across a user's connected apps, is in scope of that public program. The program rewards valid reports and offers safe harbor for good-faith research, under Anthropic's responsible disclosure policy. Anthropic says that if you find a security vulnerability, it wants to hear about it, and it names HackerOne as the place to submit the report.